`./scripts/lint` and `./scripts/test` are the two scripts that CI runs in the anthropic-sdk-typescript repository, and the repository's `CLAUDE.md` tells contributors to run them before pushing:

```sh
./scripts/lint
./scripts/test
```

Calling the tools behind these scripts directly is fine for a quick, targeted check during work. A default run calls no real endpoint: any test that does is skipped unless an environment variable turns it on.